In Claude Platform on AWS, the Anthropic-operated platform that you reach through an AWS account, "short-term API key" means a time-limited credential generated from your AWS credentials. It replaces a long-lived key provisioned in the AWS Console. Its purpose is to be handed to a separate process, such as an LLM gateway, a serverless function, or a tool that supports bearer-token authentication but cannot sign requests with AWS Signature Version 4 (SigV4). The token lasts at most 12 hours, and the SDK does not refresh it.